**System prompt instructions for progress updates on Claude Sonnet 5.5**

The system prompt can schedule when Claude Sonnet 5.5 reports on its work. First remove any instruction that holds updates back, such as "hold all findings for the final response." After that, state the points at which updates are wanted. One example asks for a line on what the model is about to do before its first tool call, plus a short recap at the end. Claude Sonnet 5.5 follows instructions like these, and human-in-the-loop work gains the most from them.